An Organization Admin for a language-tutoring product has an AWS KMS key ready and wants Claude Platform to use it. She opens the Data retention page in the Claude Console, scrolls to the bottom, and finds nowhere to register a key.

The place she needs is **Encryption keys**, the part of the Data retention page where customer-managed encryption keys (CMEK) are listed, added and verified. CMEK means using a key from your own cloud account to protect Claude data. The direct address is:

```text
https://platform.claude.com/data-controls/retention#encryption-keys
```

When **Encryption keys** isn't showing, the fix is to select **Organization** from the dropdown menu at the top of the page. That dropdown also lists workspaces, which she'll select later to attach the key. CMEK must already be turned on for her organization before she begins the setup.